**The two-arm migration: audit gain against upgrade gain**

The two-arm migration was a measured move to a newer Claude model, run with prompts of different staleness. Its harder arm used a heavily dated, extended prompt: upgrading the model alone moved accuracy barely at all, while auditing that same prompt recovered more than ten times the gap. Its milder arm used lightly planted cruft and measured a gap of about 2×. The multiple scales with how dated the prompt is, so neither number is a constant, and an app's own eval should be the judge.